**What do I get at the end of a modernize-preflight run, and where is it saved?**

The code-modernization plugin writes the report to `analysis/$system/PREFLIGHT.md`, where `$system` is the system you named. It opens with the Answers section (your replies to preflight's questions) and the Check 6 finding on scope, because downstream commands, `brief` above all, read those two. Next is a table with one row per check, showing ✅, ⚠️ or ❌, what was found, and the fix for anything not green. A verdict of Ready, Ready-with-gaps or Not ready follows for each command.

The table is also printed in the session. The run ends with the single most important fix if anything is red, and the next step: `/code-modernization:modernize-assess $system`.